**Python client for Claude Platform on AWS**

*My team is on Claude Platform on AWS. It's AWS, so I installed the `bedrock` extra of the Anthropic Python SDK. Is that the right one, and where does our workspace ID go?*

The `bedrock` extra serves the Amazon Bedrock clients. Claude Platform on AWS has a client of its own, `AnthropicAWS`, which is in beta and uses the `aws` extra:

```bash
pip install "anthropic[aws]"
```

You can supply the workspace ID in either of two ways. Passing `workspace_id` to the constructor looks like this, with your own ID in place of the placeholder:

```python
from anthropic import AnthropicAWS

client = AnthropicAWS(workspace_id="your-workspace-id")
```

Alternatively, set the `ANTHROPIC_AWS_WORKSPACE_ID` environment variable instead of passing the argument.